An engineer at a furniture retailer has cloned Anthropic's GitHub repository anthropics/commerce-agents and wants to know which code stays the same no matter how the customer-facing assistant is run. The repository's shopping agent, which a business embeds in its app for customers, runs on three paths: the Messages API, the Claude Agent SDK and Managed Agents.

Everything those three paths agree on sits in `shopping-agent/core`, the Python package `shopping_agent`. The path-specific parts are kept in sibling directories. The turn loops live in `runtime-messages-api/` and `runtime-agent-sdk/`, and the hosted path's server is in `managed-agents/`. The engineer reads `shopping-agent/core` for the shared definitions, such as types, prompt, tool contracts and gates, and opens one of the other directories to see how a particular path runs them.